# Worked example: starting a session after signing in through an identity provider

Priya signs in through an identity provider, which makes her a `person_actor` caller, and she wants a Claude Managed Agents session on Amazon Bedrock (beta).

**Getting an agent.** Her attempt to list agents is refused. Amazon Bedrock can refuse every agent operation, create agent included, for this kind of caller. A colleague who signs in as an IAM role creates an agent with an `execution_identity` (the IAM role that sessions run as) and sends Priya its ID. Only a caller signed in as an IAM role can do that.

**Choosing the form of `agent`.** In general the field accepts an ID string that pins the latest version, an object with `id` and `version`, or an `agent_with_overrides` object. A `person_actor` caller sends only the ID.

**Sending the request.** Priya supplies the two required fields, `agent` and `environment_id`. The `anthropic-version` and `anthropic-beta` headers are optional.

```http
POST /anthropic/v1/sessions

{"agent": "<agent-id>", "environment_id": "<sandbox-arn>"}
```

She leaves out `execution_identity` and `role_arn`, because she cannot name a role and either field would make the request fail. The session runs as the agent's role. Had the agent no role, she would get a 400 error.

**Considering spend.** This body has no `budget`, so the session is uncapped. Adding the optional `budget` field sets an enforced ceiling. It requires that the agent's model, and the model of every agent in its `multiagent` roster, has a list price. Otherwise the request fails with a 400 error.